**Which SDK version stops sending `files-api-2025-04-14`?**

To get beta-namespace Files API calls that omit the old `files-api-2025-04-14` header and return stable shapes under `Beta`-prefixed type names, an Anthropic SDK must be at or past a specific release. For TypeScript that is 0.122.0, for Python 1.2.0 and for Ruby 1.67.0. Go changed at 1.68.0, Java at 2.59.0, C# at 12.44.0 and PHP at 0.45.0. Rust has behaved this way since 0.1.0, its first release.